**Q: We already use the Compliance API for Claude Enterprise, and a separate group here builds on the Claude API. I heard we can view both in one place. True?**

That's true. Anthropic's March 30, 2026 announcement of the Compliance API on the Claude Platform says that organizations already using the Compliance API for Claude Enterprise can add their Claude API organization to the same parent organization. After that, they can filter activity across both from a single feed. The condition is the shared parent: your Claude API organization needs to be added to the parent organization that your Claude Enterprise setup uses.